At a wine shop's pairing kiosk, one helper function builds every user message the same way: a sentence first, then the data. Ordinary chat works, but replies that carry a cellar lookup fail with a 400 error.

The Claude API fixes the order inside a user message that returns tool output. All `tool_result` blocks come first in the content array, and text may only follow them. Opening with `{"type": "text", "text": "Here are the results:"}` triggers the 400. The helper should place its sentence last:

```json
{
  "role": "user",
  "content": [
    { "type": "tool_result", "tool_use_id": "toolu_01", "content": "4 bottles left" },
    { "type": "text", "text": "What should I do next?" }
  ]
}
```

This form is correct when the assistant turn called only client tools, meaning tools that the kiosk's code runs. A server tool call still awaiting its result rules out any text.